**Q: Will Claude Opus 5.6 go silent on a long job unless I make it check in? Our Claude Opus 4.6 agent has a scheduled status requirement for that reason.**

Claude Opus 5.6 writes its own progress updates during long agentic tasks, so you don't need to force them. A fixed schedule, such as a status message after every three tool calls, should be replaced when you migrate from Claude Opus 4.6, 4.5 or 4.1.

Remove the scheduled requirement and prompt for progress updates instead. In practice, the request for updates moves into your prompt, and the logic that forced a message at set intervals comes out of your agent.